A two-person team making a sports statistics app has budgeted a week to build an isolated container where model-written Python can run against figures gathered from the web. That week may be unnecessary. On Claude Platform, the code execution tool runs server-side, so the application has no client-side sandbox to manage.

The team pairs code execution (`code_execution_20260521`, name `code_execution`) with web search (`web_search_20260209`, name `web_search`) in the `tools` array of a Claude API request. The typical flow has three stages. Claude searches first, then runs code on the results, and then optionally searches again if the first pass surfaced a gap. Asked to compare scoring across several seasons, for instance, Claude might find while tabulating that one season is missing and go back to search for it.